Inventory report manifests and the inventory reports themselves are read by different IAM roles when Enterprise Frontier Safeguards (beta) uses your Amazon S3 bucket as customer-owned storage. The reports under `inventory/` are read by `maintenance`. The manifests can be read by a role that also holds `kms:DescribeKey`, `kms:Decrypt` and `kms:GenerateDataKey`, and that writes, reads and deletes test objects and their versions under `verify/`, where it lists object versions too. That role is `verify`. Either one can list `inventory/` and read the bucket's configuration.